**I put "1.5.0" from our manifest into `served_version_id` and the Claude Enterprise Plugins API answered 400. Isn't that the version?**

That string is the `manifest_version`, not a version ID. `POST /v1/organizations/plugins/{plugin_id}` wants a concrete ID that starts with `pluginver_`, in a body with nothing else:

```json
{"served_version_id": "pluginver_01Jd5sK2nQ8wE4rT6yU1iO3p"}
```

A `400` comes back when the prefix is missing, the value is `latest` or `null`, the field is omitted, or any extra field is present. An ID that has the prefix but isn't a version of this plugin gets `404` instead.

Look up the right ID with `GET /v1/organizations/plugins/{plugin_id}/versions`. In the Python SDK:

```python
client = anthropic.Anthropic()

for version in client.organization.plugins.versions.list("plugin_01Hq3vX8kZcN2mB7pR4tY9wL", limit=50):
    print(f"{version.id}: {version.manifest_version}")
```